**Q: Once our retention period clears the Claude Tag network events, is there still a trace that a saved credential was used through our self-hosted Agent Proxy?**

There can be. When a request uses a credential saved in your organization's settings, including one that holds only a secret reference, Anthropic can keep a usage record. It is separate from network events, doesn't follow your data retention period, and has no set expiry.

A usage record holds identifiers such as the session's, the credential's, the member's account ID, and the Slack team, channel, and thread IDs. It also holds the credential's service type, Anthropic's decision, and a keyed hash of the host. It contains no path, headers, or body.